**Q: Our MCP extension was accepted into Beta. Does it turn Stable by itself after enough time?**

No, it takes another proposal and evidence. While a Model Context Protocol extension is in Beta, you maintain a public list of known implementations along with the feedback they have given.

Reaching Stable requires a second Extensions Track SEP (a formal proposal of the same type that got you to Beta). That SEP needs two independent implementations that interoperate, one on the client side and one on the server side, plus a conformance scenario.

Stable is not the only exit from Beta. A Standards Track SEP can instead promote the extension into the core specification.